An IT administrator at a property management firm sends coworkers a link to add the company's new Zoom app. They click it, and either the redirect from the install page fails or the return trip ends in an error.

The app is built on Zoom Rivet, and the partner-built Zoom plugin in Anthropic's knowledge-work-plugins repository addresses this in its Rivet troubleshooting guide under "OAuth install/callback fails". The listed symptom is that install page redirects fail or the callback errors.

Two checks concern the app's settings. The guide says `installerOptions.redirectUri` must exactly match the Marketplace OAuth redirect, so the administrator should place the two values side by side and look for any difference. It also says the `stateStore` value must be configured and stable, so he should confirm it is set and is not changing. A third check in the guide is that the receiver mode supports User OAuth.